**How to prepare an Agent Battle event**

Agent Battle is the Minecraft workshop on Claude Managed Agents in Anthropic's `anthropics/cwc-workshops` repository. Its presenter runbook, `HOST.md`, puts the host's preparation at about 30 minutes, done once.

**Step 1: Deploy the event server.** This is the server that relays bot connections and hosts the leaderboard and admin panel. Follow `event/README.md`. Fly.io is the recommended platform, for its stable URL, restart button and Tokyo region; Cloud Run or any Docker host also works. You come away with two values: `EVENT_URL`, the server's address, and `ADMIN_KEY`, which you choose during the deploy and must keep private. Check the result by opening `EVENT_URL/admin`, signing in with the admin key and confirming that the status cards load.

**Step 2: Point the repository at your event.** In the public `cwc-workshops/agent-battle` repo, edit `.env.event`. The runbook's example values are:

```bash
EVENT_URL='https://agent-battle-tokyo.fly.dev'
LEADERBOARD_KEY='devkey'
MC_SEED='611578087908456433'        # any number; same for everyone
```

Commit and push the change. Anyone who clones the repo afterwards picks up these settings automatically and has only three things of their own to export: `ANTHROPIC_API_KEY`, a `PARTICIPANT` name and `MINECRAFT_EULA=accept`.

**Step 3: Rehearse as a participant.** Take your own laptop off any corporate VPN and work through steps 1-4 of `README.md`. Within about 2 minutes you should reach `▸ ready` and find your bot listed in the "Connected bots" table of the admin panel.